**Required Arguments pattern**

Required Arguments is a validation pattern in the command-development reference of the plugin-dev plugin (`plugin-features-reference.md`, anthropics/claude-plugins-official). It confirms that a Claude Code plugin command received both positional arguments, `$1` and `$2`, printing `OK` or `MISSING`. The example then branches with a `$IF` block whose error message carries a usage line.

```markdown
---
description: Create deployment with version
argument-hint: [environment] [version]
---

Validate inputs: !`test -n "$1" -a -n "$2" && echo "OK" || echo "MISSING"`

$IF($1 AND $2,
  Deploy version $2 to $1 environment,
  ERROR: Both environment and version required. Usage: /deploy [env] [version]
)
```